An integrations specialist wants to see how a role may use individual tools on a connector and which OAuth scopes it may receive. She lists the role's permissions with the `anthropic_beta_rbac_role_permissions` data source from the Anthropic Terraform provider (public beta), where the possible values of each item's `action` depend on the kind of resource.

For tools, she looks at `connector_tool` grants. These carry a tool-access action, which is either `use` or `always_allow`. For scopes, she looks at `connector_scope` grants. These carry the scope action `grant`, which means the role may receive the named OAuth scope when tokens are minted for the connector. So `use` and `always_allow` answer her question about tools, and `grant` answers her question about scopes.